A product manager has some features that must respond quickly and others that need deeper analysis, and he doubts that one model suits both. Thomson Reuters handled this by deploying different Claude models across its product suite. As described in Anthropic's case study, it used Claude 3 Haiku for rapid processing and Claude 3.5 Sonnet for more complex analysis, both as part of an AI architecture developed after selecting Claude in Amazon Bedrock.

Thomson Reuters also implemented prompt caching, a Claude feature, for efficient processing. CTO Joel Hron said, "We've been able to leverage a number of Claude's features, such as prompt caching, for features we've been deploying." The manager's takeaway from Thomson Reuters' setup is a pairing by task: Claude 3 Haiku where speed mattered, and Claude 3.5 Sonnet where the analysis was more complex.